The team behind a flight-delay notification service wants to inspect the HTTP headers that come back with each Claude API call. One developer proposes dropping the SDK for these calls and writing the HTTP requests by hand, because `client.messages.create()` hands her the finished message.

The Anthropic Python SDK already has a route to raw headers and other response metadata: `.with_raw_response`. It goes between `client.messages` and `create`, and in her call the model, token limit and messages are passed as usual.

```python
import anthropic

client = anthropic.Anthropic()
raw = client.messages.with_raw_response.create(
    model="claude-opus-5-6",
    max_tokens=1024,
    messages=[{"role": "user", "content": "Hello"}],
)
print(raw.headers.get("request-id"))
```

The returned `raw` object has a `headers` attribute, and `raw.headers.get("request-id")` reads one header by name. The team keeps its SDK client and gets the headers from the same call.